The Wealthbox connector for Claude has a defined audience. Its Claude marketplace listing names three groups: financial advisors, enterprise RIA firms and broker-dealers. A condition applies to all three, which is that they are "already running client relationships in Wealthbox," the CRM built for financial advisors and wealth management firms. The connector brings their existing Wealthbox data into Claude.